**Q: Where do Android Meeting SDK questions start in the Zoom plugin for Claude?**

The Zoom plugin, kept under `partner-built/zoom-plugin` in Anthropic's `knowledge-work-plugins` GitHub repository, is a Claude plugin for planning, building and debugging Zoom integrations. It includes the file `skills/meeting-sdk/references/android.md`, titled "Meeting SDK (Android) Pointers". That file exists to give Android Meeting SDK questions a stable link target. It is short and mostly routes the reader onward: its "Start here" entry points to `../android/SKILL.md`, a path relative to the `references` folder. Open `android.md` for the quick pointers, then go to `../android/SKILL.md` as the first real stop.